**Returning a JSON value from an MCP tool**

Sometimes a tool's output is best delivered as a JSON value. The Model Context Protocol (MCP, version 2026-07-28) supports this as structured content, something tools can return in addition to the usual array of content objects. Doing so is optional, so a client will also see results that contain nothing but text. When a server does supply the JSON value in response to `tools/call`, it places it in the result field named `structuredContent`.